Scheduling the release of an insurance-claims triage assistant, a project lead blocks out time for an outside approval before brokers can connect their own accounts and pay for their Claude usage. Then the accounts team mentions that Anthropic sends the company an invoice for its API usage.

That detail changes the plan. The assistant uses Linked billing, a beta feature on the Claude API through which customers link their organizations to an app and are billed for its requests. Normally, a developer proves the domain, publishes the app, and Anthropic reviews it. When Anthropic invoices the developer's organization for its API usage, the app skips that review. The project lead should confirm with finance that the organization that owns the app is the invoiced one, because an organization that isn't invoiced goes through Anthropic's review after publishing.